**Why does this Managed Agents config return a 400?**

```python
{
    "name": "web_fetch",
    "allowed_domains": ["example.com"],
    "blocked_domains": ["ads.example.com"],
}
```

One entry carries both lists. In Claude Managed Agents (beta header `managed-agents-2026-04-01`), a `web_search` or `web_fetch` entry in the agent toolset's `configs` can set either `allowed_domains` or `blocked_domains`, not both. Setting both returns a 400 `invalid_request_error` whose message includes `Only one of allowed_domains or blocked_domains may be set.`

Choose one list: `allowed_domains` names the only hosts the tool can reach, and `blocked_domains` names hosts it can never reach. The limit applies per entry, so the two tools may use different kinds of list. This Python pair is valid:

```python
"configs": [
    {"name": "web_search", "allowed_domains": ["example.com"]},
    {"name": "web_fetch", "blocked_domains": ["ads.example.com"]},
]
```